**Checking my understanding: a parallel session is a whole separate Claude Code, and a subagent is a helper inside one session?**

That's right, going by Anthropic's AI-native SDLC playbook. A parallel session is another full Claude Code instance working a separate task in its own git worktree, which is a separate checkout on its own branch. It knows nothing about the other sessions, and the engineer steering them is all they share. A subagent runs inside a single session as a scoped helper with its own context window and tool limits. It suits jobs that recur across tasks, such as verifying that the app runs as expected. Parallel sessions increase how many tasks an engineer can have in flight, and subagents keep each session focused on its own task.